Availability, the setting that decides whether members see a plugin, can install it, get it automatically, or must keep it on, exists for two kinds of plugins in a Claude Team or Enterprise organization. In **Organization settings** you can set it for plugins your organization owns and for plugins that come from Anthropic's catalogs. An item that a member created for themselves doesn't have the setting.